**New Claude for Office deployment. Use `access_policies` or `disabled_features`?**

Start with `access_policies`. The access-policies command in Anthropic's claude-for-msft-365-install plugin says new deployments should begin there. `access_policies` is a JSON list of allow/deny statements that can depend on the document in play, while `disabled_features` is one flat list that switches a feature off for everyone. The older key has not been removed: `disabled_features` remains supported for the simple flat case. Anything you would put in it can also be written in `access_policies` as a `deny` statement without a `resource`, so starting with the newer key loses none of that ability.